# Briefing: Policy Work and Privacy Design at RAINN

**Subject.** RAINN, the Rape, Abuse & Incest National Network, runs the National Sexual Assault Hotline and uses Claude Code to build its crisis support infrastructure. The statements below come from CTO William Bondurant in an interview with Anthropic.

**Policy background.** RAINN's work reaches beyond direct support. A policy team works on legislation like the Take It Down Act. Bondurant said this means RAINN understands tech-enabled sexual abuse, abbreviated TESA, from the legislative side and not just the support side, and that this perspective shapes how it builds. "We know what survivors are up against, and we build survivor-facing tools accordingly," he said.

**Current safeguards.** Bondurant named two design rules that follow:

- End-to-end encryption covers every channel.
- Survivor conversations stay inside RAINN's own environment. The AI tools RAINN builds with never receive them.

**Platform selection.** One of his two recommendations for nonprofit leaders adopting AI concerns the same issue. He advised taking encryption and confidentiality requirements seriously at the point of choosing platforms, so that the technology fits the mission. RAINN chose platforms whose privacy is end-to-end, and he cautioned that the rest of what an organization builds doesn't matter if it skips this step.

**Planned work.** The next build Bondurant said he wants is a real-time search sidebar for support specialists, the trained professionals who staff the hotline. He compared it to the way the Claude plugin appears in Excel, Word or PowerPoint. A specialist would pose a question and receive an answer drawn from RAINN's own information database. He set two conditions on it: the sidebar would work "without storing anything, and without Claude ever reading the survivor's side of the conversation."